The `mode:` field of `allowlist.yaml` in the `legal-builder-hub` plugin takes `restrictive` or `permissive`. Restrictive is the fail-closed template default and refuses unknown sources until they are added. Permissive flags unknown sources and asks before installing. The `cold-start-interview` skill offers permissive to solo and small firms, which lack IT-curated publisher lists and would otherwise see everything refused. It keeps restrictive for midsize and large firms, in-house teams and government. Claude always confirms the mode and is told never to write permissive without explicit user consent.